**Q: Won't a huge batch job on Anthropic's Message Batches API eat into the rate limits my live app depends on?**

No. Anthropic lists enhanced throughput as one of the benefits of the Message Batches API, its asynchronous route for processing large groups of queries. According to Anthropic's October 8, 2024 announcement, the API offers higher rate limits so that you can process much larger request volumes without impacting your standard API rate limits. A developer can therefore push non-urgent work, such as analyzing customer feedback, through batches while the standard API limits that serve real-time calls stay unaffected.